Before adding her own tools, a developer wants to know what the demo agent is allowed to use and what is already installed in its container. For the claude-quickstarts NVIDIA OpenShell demo, two files answer that.

The agent file, `agents/openshell-demo.md`, pins the toolset that `ant beta:worker run` serves and switches off `web_fetch` and `web_search`:

```yaml
tools: [{type: agent_toolset_20260401}]
```

The `Dockerfile` starts from `debian:12-slim`. It installs `ant` at version 2.0.0, pinned by `ARG ANT_VERSION` and verified against a pinned SHA-256, plus `rg`, `git`, `curl` and `jq`. It creates a non-root user and `/workspace`. There is no entrypoint, since OpenShell ignores it. Anything else her agents need gets added to this image.